**Troubleshooting: Claude Code runs at a different effort level than you saved**

*Symptom:* you chose an effort level for a model, but a later Claude Code session uses another one. Work through these checks.

**Was the level saved?** Claude Code records `low`, `medium`, `high`, or `xhigh` in the `modelSettings` key in two situations. One is saving the level as your default with `/effort` or the `/model` picker's effort slider in an interactive session on your machine. The other is picking it in the VS Code extension's model picker. In some sessions `/effort` applies to that session only.

**Was it saved for this model?** The level is written under the model that was active at the time, so other models are unaffected.

**Does a higher-precedence file set effort?** Claude Code resolves each model on its own. It uses the highest-precedence settings file that sets either a `modelSettings` `effortLevel` for the model or a top-level `effortLevel` that applies to the model. An `effortLevel` in managed settings therefore outranks a level you saved in user settings.

**Did the session start with `--effort`?** That flag can override a saved level.

**Did you edit the top-level key and see no change?** In the same file, the model's `effortLevel` inside `modelSettings` takes precedence over the top-level `effortLevel`.

**Did `/effort auto` seem incomplete?** It clears the saved level for the current model and nothing else. Other models' entries survive, as does any top-level `effortLevel`, which may still apply. To alter or delete another model's saved level, edit its entry directly.